# Spend limits, reports and analytics across the Anthropic CLI 2.x releases

The 2.x line of the Anthropic CLI (`ant`) began with version 2.0.0 on 2026-10-21. That release added support for a new API version, `2026-10-21`, and the addition was marked as a breaking change. It also extended the operation that lists spend limits with a `workspace_id` filter and a scope type named `usage_tier`.

Reporting changed two days later. Version 2.2.0 (2026-10-23) introduced usage and cost reports by dimension and marked the older reports as legacy. Support for message threads shipped in the same version. The reports grew again in 2.8.0 (2026-11-09), which added filtering and grouping by parent organization.

Between those two releases, version 2.5.0 (2026-11-02) added generally available (GA) methods in three areas: analytics, spend limits and RBAC (role-based access control). It also let the CLI fill RBAC and spend limit request IDs from piped output.

Beta analytics features continued to appear after the GA methods. Version 2.16.0 (2026-12-03) added the beta analytics list of projects in the new projects experience, alongside two command-line flags, `--color` and `--no-color`.

For a script, these dates translate into minimum versions. Filtering spend limits by `workspace_id` needs 2.0.0, reports by dimension need 2.2.0, the GA spend limit methods need 2.5.0, grouping a cost report by parent organization needs 2.8.0, and the beta project list needs 2.16.0.